**"Can't move in full yet": an Owner's last step in the Claude Design move**

"Can't move in full yet" is where an Owner or the Primary Owner (Team and Enterprise plans) can move everyone's standalone Claude Design projects without their blocking files after "Move everything." Use it last. The files are left out for good, private projects included, and project owners aren't asked or messaged, so tell them beforehand.

1. Once people fix their files, click "Move what's left" in the banner or the Claude Design menu on the Artifacts page, and let it finish.
2. Open "Can't move in full yet" in the results.
3. Click "Move without those files."